**An interactive workflow for `anthropics/claude-code-action@v1`**

The Claude Code GitHub Action, referenced as `anthropics/claude-code-action@v1`, runs in interactive mode in the workflow below because the step has no `prompt` input. The workflow listens for newly created issue comments and pull request review comments, and Claude responds whenever one of them mentions `@claude`. Authentication uses the `ANTHROPIC_API_KEY` secret.

```yaml
name: Claude Code
on:
  issue_comment:
    types: [created]
  pull_request_review_comment:
    types: [created]
jobs:
  claude:
    if: contains(github.event.comment.body, '@claude')
    runs-on: ubuntu-latest
    permissions:
      contents: write
      pull-requests: write
      issues: write
      id-token: write
      actions: read
    steps:
      - uses: actions/checkout@v6
        with:
          fetch-depth: 1
      - uses: anthropics/claude-code-action@v1
        with:
          anthropic_api_key: ${{ secrets.ANTHROPIC_API_KEY }}
```